**`api_error` (500) in the Claude API**

`api_error` with HTTP 500 reports an unexpected error internal to Anthropic's systems. Before retrying, look at the response's `x-should-retry` header, and don't retry when its value is `false`. If the error persists, contact support and provide the request ID, which the error response includes in its `request_id` field.